**I've always set cache breakpoints block by block. How does the Cookbook's multi-agent latency loop handle caching in its API call?**

It passes `cache_control` at the top level of the request, which turns on automatic prompt caching. This is the Messages API call in the Claude Cookbook's Python notebook "Multi-agent teams under latency pressure and budgets":

```python
resp = await client.messages.create(
    model=MODEL,
    max_tokens=16000,
    system=system,
    tools=tools,
    messages=messages,
    cache_control={"type": "ephemeral"},
    output_config={"effort": EFFORT},
    **({"metadata": {"user_id": USER_ID}} if USER_ID else {}),
)
```

`MODEL`, `EFFORT` and `USER_ID` are notebook settings, and the default model is `claude-fable-5-1`. The `metadata` argument is sent only when a user ID is set. Caching matters because agent histories fill up with tool results. The elapsed-time line is appended at the tail, so earlier content is normally still a cache hit on the next call.